How long does an uploaded file stay available for Claude API requests? It remains until you delete it or until its expiration timestamp, `expires_at`, arrives. Once deleted there is no way to recover it, and API access ends shortly after, although an active Messages API call and its tool uses may still hold the file. Removal then follows Anthropic's data retention policy. The Claude Files API endpoint for deleting on demand is `DELETE /v1/files/{file_id}`.